**Claude models that have `eu` but not `jp` on Amazon Bedrock**

Routing with the `eu` prefix, but not with `jp`, describes two sets of Claude inference profile IDs on Amazon Bedrock. One set supports four prefixes, `global`, `us`, `eu` and `au`: Claude Sonnet 5 (`anthropic.claude-sonnet-5`), Claude Opus 5 (`anthropic.claude-opus-5`) and Claude Opus 4.6 (`anthropic.claude-opus-4-6-v1`). The other stops at three, `global`, `us` and `eu`: Claude Mythos 5.2 (`anthropic.claude-mythos-5-2`), Claude Fable 5.2 (`anthropic.claude-fable-5-2`) and the deprecated Claude Opus 4.5 (`anthropic.claude-opus-4-5-20251101-v1:0`).